**Code review: stripping thinking blocks from a Claude API tool loop**

This pull request changes how an order-tracking agent on `claude-sonnet-5-6` builds its JSON requests. The author wants smaller follow-up requests, so the second request now resends the assistant message without the `thinking` block, which holds the reasoning that Claude produced before the tool call:

```json
{
  "role": "assistant",
  "content": [
    {
      "type": "tool_use",
      "id": "toolu_01CswdEQBMshySk6Y9DFKrfq",
      "name": "get_order",
      "input": { "order": "A-118" }
    }
  ]
}
```

**Comment 1: the cost observation is correct.** A tool loop counts as a single assistant turn until Claude gives its full response. Reasoning produced by an earlier request of that turn is charged as input when the later requests of the turn run.

**Comment 2: that carry-over is expected behavior.** It is not a quirk of Claude Sonnet 5.6. Every model keeps the current turn's earlier thinking in its context. Claude is continuing one response, so it needs the reasoning that led to `get_order`.

**Comment 3: please revert the stripping.** With all thinking blocks removed, Claude loses that reasoning even when no error appears. Partial removal is worse: editing, reordering or dropping some blocks of a run returns a 400 error, and keeping `thinking` while discarding `redacted_thinking` leaves the turn incomplete and can also return a 400. Send the assistant message whole, with its blocks in their original order.

**Comment 4: look at prompt caching.** Thinking blocks are cached along with the tool results that come after them. Keep one `thinking` setting for the entire turn, because a change between a tool call and its result makes cached messages miss, and the API serves that request with thinking off.

Changes requested.